A librarian generating a reading list in Word has three wishes for her table: some space around the text in every cell, a top row marked as the heading, and heading text sitting in the vertical middle of its cell.

The `docx` JavaScript library handles each at a different level, as shown in `docx-js.md`, the docx skill tutorial in the resume-generator demo of anthropics/claude-agent-sdk-demos. Cell margins are set once for all cells with `margins` on the `Table`. A header row is marked with `tableHeader: true` on the `TableRow`. Vertical centering uses `verticalAlign: VerticalAlign.CENTER` on the `TableCell`.

```javascript
new Table({
  columnWidths: [4680],
  margins: { top: 100, bottom: 100, left: 180, right: 180 },
  rows: [
    new TableRow({
      tableHeader: true,
      children: [
        new TableCell({
          width: { size: 4680, type: WidthType.DXA },
          verticalAlign: VerticalAlign.CENTER,
          children: [new Paragraph({ children: [new TextRun("Header")] })]
        })
      ]
    })
  ]
})
```

The margin values here are the ones the tutorial's example uses.